# Worked Example: One MCP Request and Its Possible Replies

This example follows a single exchange under Model Context Protocol (MCP) specification 2026-07-28, where every message MUST conform to JSON-RPC 2.0. The method name is a placeholder, and the request's `_meta` metadata is left out for brevity.

**The request.** A client starts an operation by sending the server `jsonrpc`, `id`, `method` and optional `params`:

```json
{ "jsonrpc": "2.0", "id": 7, "method": "placeholder-method" }
```

The ID could equally be a string such as `"req-7"`. It cannot be `null`, a rule that sets MCP apart from base JSON-RPC. Until the reply arrives, the client must not give ID `7` to another request, since an ID MUST NOT match one that the sender has issued and is still awaiting a response for.

**Success.** When the operation completes successfully, the server sends a result response:

```json
{ "jsonrpc": "2.0", "id": 7, "result": { "resultType": "complete" } }
```

The ID repeats the request's ID, and the `result` field is required. Inside it the server may use any JSON object structure, provided that `resultType` is present.

**Failure.** An error response has an `error` field holding an integer `code` and a `message`. It may add `data` of any type, such as nested errors, and it also echoes ID `7`.

**The exception.** Suppose the request was so malformed that the server could not read its ID. The error response may then go without one, which is why `id` is optional in this shape:

```typescript
{
  jsonrpc: "2.0";
  id?: string | number;
  error: { code: number; message: string; data?: unknown };
}
```